Pointing a Claude Agent SDK runtime in Claude Commerce Agents at a cloud platform takes an environment variable. Setting `CLAUDE_CODE_USE_FOUNDRY=1` selects Microsoft Foundry, and `CLAUDE_CODE_USE_VERTEX=1` selects GCP Vertex AI. For AWS Bedrock, either `CLAUDE_CODE_USE_BEDROCK=1` or `CLAUDE_CODE_USE_MANTLE=1` works. A company's own gateway is named with `ANTHROPIC_BASE_URL`. Without any of these, requests go to the Anthropic API. All of these variables are set in `options.env`.